**Briefing: Why Amira Learning Selected Claude**

**Subject.** Amira Learning makes Amira, an AI reading assessment and tutoring technology. This briefing summarizes the reasons for its model choice as given in Anthropic's customer case study, mostly in the words of Ran Liu, Amira's Chief AI Scientist. The case study does not name a Claude model version.

**The requirement.** Amira wanted AI able to engage students in sophisticated educational conversations about texts without loosening strict safety standards for young learners. The work called for advanced technology and deep pedagogical expertise together.

**Criterion 1: benchmark performance.** Amira tested widely before deciding. "We conducted extensive benchmarking across a variety of commercial and open-source models and found that Claude performed exceptionally well," Liu said. Human content experts evaluated the generated dialogues for quality and educational value, and Claude consistently earned high scores from them.

**Criterion 2: safety.** Safety carried equal weight in the selection. Liu said, "We know Anthropic prioritizes safety and accuracy in their models." Liu also described Amira's own data handling: Amira runs on private, secure AI systems, the data that students generate stays inside its infrastructure, and external AI providers cannot access it. By Liu's account, student data is never shared with, or used to train, any public AI models or third-party foundation models.

**Criterion 3: language ability.** The case study says Claude's language capabilities further distinguished it from competitors. In Liu's words, "Claude has consistently performed well with language tasks, making it well-suited for the dialogues that power comprehension tutoring in Amira."